The head of information security at a regional retailer has been asked which protection vendors recently became available as partners for the company's AI platform. He needs names before a budget meeting.

Claude Marketplace, where teams find partner tools and services to get more from Claude, gained several security listings in an update that Anthropic announced on November 4, 2026. The new security listings included Chainguard, Checkmarx, Cyera, Rubrik, and Tanium. Those five were the security partners that the announcement named, and they arrived alongside additions in developer infrastructure, creative, and productivity work. He can bring the five names to the meeting together with one budget point: eligible enterprise customers can apply a portion of their committed Anthropic spend toward these solutions.